735 billion tokens across 12.6 million AI conversations is the volume one customer support platform reported for the 90 days through October 5, 2026. The token count was also stated in rounded form as "more than 700 billion tokens." The figures are self-reported by Richpanel, the helpdesk company, and appear on the Richpanel AI listing in the Claude marketplace.